Qualified ZDR eligibility is the zero data retention status of structured outputs on Claude Platform. Under it, neither your prompts nor Claude's outputs are stored. The single item kept is the JSON schema, which is cached for as long as 24 hours from its most recent use. Strict tool use (`strict: true` on tools) falls under the same terms, since it runs on the same grammar pipeline. Restrictions apply to Covered Models.